**Q: I'm new to this topic. Can you give me a concrete picture of what an AI summary changes for someone with a court case in India?**

Utkarsh Saxena, CEO of Adalat AI, offered an example about the nonprofit's WhatsApp helpline. Adalat AI selected Claude Sonnet 4.5 and Haiku 4.5 for its work. Saxena described a 15-page court order in English legal jargon that Claude summarizes into three clear paragraphs in Kannada or Hindi. The paragraphs explain what was decided, what the litigant (the party to the case) needs to do, and when the next hearing is. He said this turns court records into actionable information: "For the first time, a litigant can understand their own case without depending entirely on their lawyer or a paid intermediary."